**Q: I opened the Claude Agent SDK Excel Demo expecting everything, Python included, to be under `src/`. Where does each piece actually live?**

The Python code is outside `src/`. In Anthropic's Excel Demo, a top-level `agent/` folder holds the Python examples and the Excel agent setup, including `create_workout_tracker.py` and `create_budget_tracker.py`. The `src/` folder contains the desktop application, split into `src/main/` for the Electron main process and `src/renderer/` for the React UI components. The `package.json` file is at the project root.

```
excel-demo/
├── agent/          # Python examples and Excel agent setup
├── src/
│   ├── main/       # Electron main process
│   └── renderer/   # React UI components
└── package.json
```

The project is a demo for local development only.